`OktaSCIMV2` or `AzureSCIMV2` on an activity's actor is a value of `idp_connection_type`, a field that can also be null. It appears beside `directory_id` and `workos_event_id` on changes pushed by an identity provider over SCIM directory sync. Microsoft Entra ID, JumpCloud and Okta are examples of such providers. The Claude Compliance API Activity Feed labels the performer of these changes with the `actor.type` value `scim_directory_sync_actor`.